**My test on Claude Opus 5.5 showed mismatched thinking passing with no error. Can I skip the 400 handler?**

Keep it. The test, in which you change `system` on a conversation holding a thinking block and resend it with the beta header `thinking-binding-controls-2026-08-01` and `prefix_mismatch_behavior` unset, describes that single request. It guarantees nothing about later ones. On Claude Opus 5.5, a failed prefix check (content before a thinking block changed) can give either a 400 error or no error on the Claude API. If you leave the setting unset, catch the 400 and also watch `input_transformations` for `thinking_mismatch_allowed` entries. For one consistent result, make your integration append-only or set `prefix_mismatch_behavior`.